"Draft your roster" is an exercise in Claude Academy's course "Building Effective Human-Agent Teams," and it has three steps. The learner first names a project that starts soon and the people on it. Next, the learner opens the roster prompt provided with the exercise and fills its brackets with the team and project details. The last step is marking one job that the learner would not hand to an AI agent yet.